**Q: I thought anything an admin pushes from the console applies silently. Why is a developer being asked to approve the hook I added?**

Not every change is silent. Some changes to Claude Code's server-managed settings, the policy delivered from the claude.ai admin console or a self-hosted Claude apps gateway, need approval. A hook is one example, and an `env` variable is another. When Claude Code asks the developer to approve such a change, the change waits until the developer does so.

The prompt isn't universal, though: some kinds of sessions apply the change without asking. When you roll out a hook or an `env` variable through server-managed settings, expect it to be pending for developers who were prompted and haven't approved it yet.